**Q: 2048 or 1024 for the advisor cap: is there any data?**

There is, and 2048 is the recommended starting point for `max_tokens` on the Claude Messages API advisor tool (`advisor_20260301`, beta). Anthropic tested on a hard reasoning benchmark with n = 40 per configuration:

| `max_tokens` | Mean advisor output tokens | Calls truncated |
| --- | --- | --- |
| unset | ~4,200 to 5,900 | n/a |
| 2048 | ~630 to 840 | ~0% |
| 1024 | ~370 to 480 | ~10% |

At 2048, output dropped roughly 7x with no detectable quality loss. The minimum, 1024, cut output roughly 10x, at the price of truncating about one call in ten. Accuracy differences among all configurations were within noise at that sample size, so validate the choice on your own workload.